The file `claude_agent_sdk/chief_of_staff_agent/CLAUDE.md` in Anthropic's claude-cookbooks GitHub repository is the project context file for the example Chief of Staff agent, one of the repository's recipes for building agents with the Claude Agent SDK. Its title is "CLAUDE.md - Chief of Staff Context". The file describes a sample company called TechStart Inc. The figures, people and decisions it attributes to TechStart Inc are sample data written for the example and do not describe a real business.